A sailing club's Python voice assistant reads out one forecast, pauses, then continues. When a member names two cities, the developer's loop receives two lookups at once and the spoken pacing breaks.

The Claude API allows several tool calls per response by default. In the Python SDK, adding one `tool_choice` argument to an otherwise standard tool use request caps that at one:

```python
client = Anthropic()

response = client.messages.create(
    model="claude-opus-5-6",
    max_tokens=1024,
    tools=[{
        "name": "get_weather",
        "description": "Get the current weather in a given location",
        "input_schema": {
            "type": "object",
            "properties": {"location": {"type": "string"}},
            "required": ["location"],
        },
    }],
    tool_choice={"type": "auto", "disable_parallel_tool_use": True},
    messages=[{
        "role": "user",
        "content": "What is the weather in San Francisco and New York?",
    }],
)
```

With type `auto`, Claude Opus 5.6 (`claude-opus-5-6`) calls at most one tool in each response and may answer in text alone. The tools, messages and other arguments stay as they were.